**Claude for Government: what's the per-seat price and the minimum seat count?**

There is neither. Claude for Government, Anthropic's FedRAMP High offering, has no per-seat fee and no seat minimum. It is sold as prepaid usage, which you buy in fixed increments, and it carries a hard not-to-exceed cap, a ceiling that spending cannot pass. To learn the actual pricing, contact Anthropic sales. The model differs from Claude Enterprise, which charges $20 per seat per month billed annually, bills usage separately at standard API rates, and requires at least 20 seats. A small team can therefore buy Claude for Government without meeting any headcount threshold.